**I lead a team where every designer formats specs differently, and reviewers complain they can't find anything. I've tuned /design-handoff for my own projects. Does that help anyone else?**

It does once you share it. Your customized /design-handoff skill, which began as part of the Design plugin for Claude Cowork, now carries your section order, your decision-log format and your contradiction flags. Sharing it with your teammates means every designer on the team writes specs the same way. That addresses the complaint you're hearing, because reviewers know exactly where to look in a spec no matter which designer owns the project.